Building a Change Data Capture (CDC) pipeline from end to end on Confluent Cloud can combine Debezium source connectors, a transformation step in Flink, and Tableflow to integrate with a data lake. A skill for Claude sets up pipelines of this shape, with supported formats that include Avro and JSON_SR. It comes with the Streaming Skills Plugin and is called `confluent-cloud-cdc-tableflow`.